**I run security reviews for an agency. What does Claude for Government Desktop give my team to work with?**

Security teams get two things, according to Anthropic's changelog entry of July 7, 2026. The first is audit logs that are tamper-evident. The second is documentation meant to support the agency's ATO (authorization to operate) process. Anthropic describes the documentation as support for that process, which belongs to the agency. These items were listed when Claude Code and Claude Cowork became available in public beta in Claude for Government Desktop, a product that is delivered through a FedRAMP High authorized environment.